A bucket that sessions can write to through the self-hosted Agent Proxy for Claude Code needs two settings turned on: public access prevention and uniform bucket-level access. Access itself goes to the proxy's Google Cloud identity one bucket or dataset at a time, and admin roles stay out of the grant. Running BigQuery queries takes one additional role on top of that data access, granted on a project: BigQuery Job User.